Searching the Amazon Bedrock side of her setup, Mei finds no place to register the tour operators that use her itinerary builder. She wants one record per operator so that Claude requests can be attributed to each.

Those records are user profiles, and for Amazon Bedrock they are created in an Anthropic organization on another platform. The default is an organization on the Claude API. The alternative is to create them on Claude Platform on AWS.

A profile also has an access type. Bedrock works with both values, `application` and `passthrough`, so the platform doesn't force the choice. Claude Models on Google Cloud (Google managed) accepts either type as well.

If Mei also serves operators on the Claude API, every profile belongs in the organization that serves them there. Her AWS account then gets linked to that organization before it sends profile IDs.